A 400 error that appears while pinning the inference geography of a Claude Managed Agents (beta) agent can come from a mismatch between the model and the setting. Geo pinning depends on the model, and the API answers with status 400 when the chosen one doesn't support it. The setting involved is `inference_geo`, which is placed next to `id` in the agent's `model` object.